When Claude should have no WebFetch tool at all in sessions that run behind a self-hosted Agent Proxy, use a permission rule. WebFetch can otherwise reach hosts the proxy allows, with the host's credential added by the proxy. Find the Claude Code managed settings that reach your sessions, and include the value `WebFetch` in their `permissions.deny` list to switch the tool off.